A field the developer has never seen shows up in an Anthropic record at a pet supplies marketplace. He invents a new top-level name for it, translated into the company's own style, and wonders whether that was right.

The OCSF 1.6.0 mapping for Compliance API Security posture activities has a standing rule for this. (OCSF, the Open Cybersecurity Schema Framework, is an open schema for security events.) Every field without an OCSF attribute goes into the `unmapped` object under its Activity Feed name, meaning the name it arrived with. That includes fields the handler does not recognize. For instance, `actor.type` is copied unchanged:

```json
{ "unmapped": { "actor": { "type": "user_actor" } } }
```

A companion rule covers missing data: when an activity field is absent or `null`, leave the OCSF attribute out of the event.